Trying to keep spending down, a skincare seller asks whether her presenter and her serum bottle can go straight into the video step without a combined still in between. In the QuickDesign skill (anthropics/claude-plugins-community) this is the "direct R2V multi-ref" path for avatar-plus-product UGC. The avatar and the product are passed as two separate `--reference-image` flags, and Seedance R2V, the reference-to-video model, composes the interaction itself during generation.

This path is cheaper than first rendering the composition as a Nano Banana image edit. The skill also names its risk: nobody sees the composition until the video lands, and if R2V does not have the avatar holding the product naturally, the segment is wasted. She saves the cost of the edit but gives up the chance to check the pose beforehand.